A name conflict on a repeated create does not prove that your first try worked, since the plugin might be someone else's or might predate your attempt. In Claude Platform's Plugins API, keep the existing plugin only when it belongs to you and its `created_at` does not fall before your first Create a plugin request. Leave some room for your clock and the server's clock to disagree. The plugin to fetch is the one in `details.plugin_id` of the `409 plugin_name_taken` response, when that field is present. Every other case is a regular `plugin_name_taken` error.